**I assumed BlackLine was a general-purpose AI assistant for any department. Is that right?**

No, its focus is finance. On the Claude Marketplace, BlackLine calls itself the Agentic Financial Operations Platform for the Office of the CFO (chief financial officer), and the users it names are finance and accounting teams. BlackLine says it helps those teams do three things: connect data, automate complex processes, and orchestrate work across the financial ecosystem. The specific activities in its listing, such as the financial close and invoice-to-cash operations, all fall within finance and accounting work.